A deployment job that already holds a Claude Platform API key still lacks the credential for managing MCP tunnels. Tunnel management is not done with an API key. The job has to go through Workload Identity Federation to get an access token, and that token must carry one particular scope: `workspace:manage_tunnels`. Set up federation for the job before you add any step that manages tunnels.